Lena runs a training company that schedules many online workshops. She wants her booking system to set up each workshop in Zoom Events, edit it, show the full schedule and remove cancelled ones. Her contractor asks for the exact permissions involved.

The Events table in the granular OAuth scopes reference of the Zoom plugin for Claude, in anthropics/knowledge-work-plugins, gives a granular scope (a permission string) for each of six endpoints. Listing events uses `zoom_events:read:list_events`, getting one event uses `zoom_events:read:event`, updating uses `zoom_events:update:event`, and deleting uses `zoom_events:delete:event`. Creating an event and the endpoint named Event actions share one scope, `zoom_events:write:event`, so six endpoints come to five scopes.

Every one of them has an `:admin` variant, such as `zoom_events:write:event:admin`. Editing an existing workshop falls under the `update` scope, which is separate from the `write` scope used to create it.